**Knowing which organization an admin change affects in Claude for Government**

A tenant admin responsible for more than one organization in Claude for Government needs to tell whether an edit lands on a particular organization or on the tenant. Each page in the Admin Console gained an indication of exactly that: it names the organization or tenant to which changes made there apply. This was the improvement delivered in Claude for Government release 2026.09.03.1.